Amazon Bedrock supports mid-conversation system messages, which insert system instructions partway through a conversation, via the Messages API for nine models:

- Claude Fable 5.1 and Claude Fable 5
- Claude Mythos 5.1 and Claude Mythos 5
- Claude Opus 5.5, Claude Opus 5, and Claude Opus 4.8
- Claude Sonnet 5.5
- Claude Haiku 5.5

Claude Fable 5.2, Claude Mythos 5.2, Claude Opus 5.6, and Claude Sonnet 5.6 are absent from this list. Amazon Bedrock (`bedrock-runtime`) is a separate entry with its own model list.